**Design note: where state and configuration live in Claude Managed Agents**

Claude Managed Agents is a beta available on the Claude API, Claude Platform on AWS, Amazon Bedrock, and Claude Models on Google Cloud (Anthropic managed). It divides what a Messages API loop passes on each request between two resources, the agent and the session.

*The agent holds configuration.* Model and system prompt are set on the agent definition. Web tool settings also become one-time configuration: `user_location`, `max_content_tokens`, `blocked_domains` and `allowed_domains` go on the `web_search` and `web_fetch` entries of the agent toolset's `configs` array. Additional context can come from skills, file resources or the system prompt.

*The session holds the conversation.* In the Python SDK, a session is created from an agent's ID and version plus an environment ID. Here `client` and `environment` already exist:

```python
agent = client.beta.agents.create(
    name="Task Runner",
    model="claude-opus-5-6",
    tools=[{"type": "agent_toolset_20260401"}],
)
session = client.beta.sessions.create(
    agent={"type": "agent", "id": agent.id, "version": agent.version},
    environment_id=environment.id,
)
```

*Retention follows from server-side state.* A session is a stateful resource whose transcript stays until you delete it. Managed Agents is not eligible for Zero Data Retention (ZDR), apart from self-hosted Managed Agents under Legacy ZDR.

*The model must be a supported one.* The full set is `claude-opus-5-6`, `claude-opus-5-5`, `claude-opus-5`, `claude-opus-4-8`, `claude-opus-4-7`, `claude-opus-4-6`, `claude-opus-4-5-20251101`, `claude-sonnet-5-6`, `claude-sonnet-5-5`, `claude-sonnet-5`, `claude-sonnet-4-6`, `claude-haiku-5-5`, `claude-haiku-4-5-20251001`, `claude-fable-5-2`, `claude-fable-5-1`, `claude-fable-5`, `claude-mythos-5-2`, `claude-mythos-5-1`, `claude-mythos-5` and `claude-mythos-preview`.